**Q: So I built a research agent on the Claude API, and I've been timing each request until it completes. Is that what I should be optimizing?**

You are timing a real measure, but not the one that matters for an agent. The time until a single response is complete is called time to finish, and some people abbreviate it TTLT. It describes one call.

An agent runs a loop, so the wait that matters is the whole task: every call in the loop plus everything that happens between those calls, such as tool execution. Start the clock when the task begins and stop it when the task is done. Per-call numbers alone leave the gaps between calls uncounted.